**Console work and tunnel stack work**

The tunnel stack is the part of an MCP tunnels deployment (research preview on Claude Platform) that runs inside your own network, deployed with Helm or Docker Compose. The Claude Console covers the other half: creating the tunnel, registering your certificate authority (CA) certificate, retrieving the tunnel token, and attaching upstream MCP servers, meaning the private servers behind the tunnel, to an agent.